**"Multi-agent teams under latency pressure and budgets" (Claude Cookbook)**

This Claude Cookbook notebook, published September 18, 2026, is Python starter code on the Messages API for a team in which a lead agent spawns helper agents. The team shares one clock, shown to every agent before each of its turns as a line like `[elapsed 252s]`. Pacing is then changed in one of two ways: a single latency pressure sentence saying that time matters, or a budget on the clock line, as in `[elapsed 252s / 600s]`. The default model is `claude-fable-5-1`, and the approach has not been fully tested on Claude Opus 5 and earlier models.